**Claude Enterprise groups: creation methods and limits**

Groups in a Claude Enterprise organization come into existence in one of two ways: an admin creates them manually, or they sync automatically from the organization's identity provider via SCIM. Each organization can have up to 1000 groups. A member may belong to any number of them, since no membership limit exists, but belonging to more than 250 groups can slow performance.